Someone building a language-tutoring service has added her team's encryption key and can see it in the Claude Console. Her IAM role covers only signing in, adding keys and viewing them, and the next step is to connect the key to a workspace.

With customer-managed encryption keys (CMEK) on Claude Platform on AWS, attaching a key needs more permissions. The IAM principal she signs in with needs either `aws-external-anthropic:UpdateWorkspace` or `aws-external-anthropic:CreateWorkspace`. It also needs three AWS KMS actions on the key itself: `kms:DescribeKey`, `kms:Encrypt`, and `kms:Decrypt`.

If she wants to pick the key from a list, her principal needs `kms:ListKeys` and `kms:DescribeKey`. Picking from a list is optional, so her administrator can leave `kms:ListKeys` out when that convenience isn't wanted.